Returning from a long trial, a legal operations manager notices that a community skill on her machine is inactive. She cannot remember whether she switched it off herself before leaving and wants a record to check.

The legal-builder-hub plugin, from Anthropic's claude-for-legal repository, keeps one. Its `/disable` command, which turns off a hub-installed community skill without removing the files, logs the action each time to this file:

```
~/.claude/plugins/config/claude-for-legal/legal-builder-hub/install-log.yaml
```

Opening `install-log.yaml` lets her see whether the skill was disabled through the command, since logging is one of the listed steps of `/disable` alongside the file renames. The install log has a second use as well: the `disable` skill tells Claude to consult it when checking that a skill was installed through the hub.